**Questions and answers: training, role prompts and incomplete tool calls**

These answers draw on reference answers from the evaluation set of the Claude Cookbook guide "Retrieval augmented generation". The guide was published on July 2, 2024, and its statements about model behavior describe the Claude models of that time.

*Why is Claude different from a plain pretrained language model?*
A pretrained LLM begins by training on unlabeled text. That stage alone does not make it inherently good at answering questions or following instructions. Claude received further training and fine-tuning on top, RLHF among it, and this extra work is what makes it more capable across a variety of tasks.

*What helps when Claude reviews a legal contract?*
Role prompting helps, meaning that the prompt tells Claude which role to take. The reference answer recommends supplying a specific role context, such as General Counsel, with XML tags. With that context Claude is better able to catch critical legal issues and risks that could otherwise be missed, the kind of finding that can save a company from significant risk.

*Which model asked for missing details in a tool call?*
When a request lacked information that a tool call needed, the two model lines of July 2024 tended in different directions. Opus was more likely to ask for clarification. Sonnet was more likely to infer or assume the missing parameters. The comparison names the models without version numbers and speaks of likelihoods, so neither behavior was guaranteed, and it makes no claim about later releases.

*How did that difference bear on a choice?*
A builder at the time who wanted the user consulted about gaps had reason to look at Opus, while one using Sonnet had reason to check inferred parameter values.